# Code review: a local configuration file for Claude Desktop

A script copies this JSON file to devices as their only Claude Desktop configuration.

```json
{
  "inference": {
    "inferenceGatewayAutoModeServerChecks": true
  },
  "workspace": {
    "skillScanningEnabled": true,
    "projectsEnabled": true
  },
  "appearance": {
    "sessionStatusLine": {
      "command": "/usr/local/bin/status-line"
    }
  }
}
```

**Fix the inference key.** `inferenceGatewayAutoModeServerChecks` is the MDM name of the boolean "Server-side Auto mode checks" key from v4.16336.0 (2026-11-03). The JSON form is:

```json
{
  "inference": {
    "autoModeServerChecks": true
  }
}
```

**The workspace block is right.** Both booleans arrived in v4.4212.0 (2026-10-29) under `"workspace"`. `projectsEnabled` allows projects, and `skillScanningEnabled`, which scans user-created skills, shipped as Beta.

**The status line is right.** `sessionStatusLine` is an object key from v4.4212.0, and it belongs under `"appearance"` with a `command` string. The author also proposed a separate Windows program. Release v4.16336.0 added a `platformOverrides` member for that, with a different program for `win32`, `darwin` or `linux`, and omitted systems run the setting's own program. Hold that edit until all devices are updated, since older versions reject the whole setting when the member is present and display no status line.

**Decide on network access.** The file leaves `coworkEgressAllowedHosts` unset. As of v4.16336.0, on a device configured only by a local file, even one copied by a script, an unset value no longer keeps the Code tab's shell commands off the network, unless `blockReadsOutsideWorkingDirectories` is on. An empty list still allows no host for shell commands where Claude Code's sandbox runs. Cowork and Chat did not change.